Priya's fitness coaching app for Windows fails with an error each time a client enters the session, right where she tries to display the newcomer's picture. The video-sdk skill of the Zoom plugin in Anthropic's knowledge-work-plugins repository lists this as a common mistake with the Windows Zoom Video SDK: subscribing too early. Her code calls `subscribeWithView` on the user's video canvas inside the `onUserJoin` callback, and at that moment the video is not ready.

The fix is to move the call to `onUserVideoStatusChanged` and check first that the video is on:

```cpp
void onUserVideoStatusChanged(IZoomVideoSDKVideoHelper* helper,
                              IVideoSDKVector<IZoomVideoSDKUser*>* userList) override {
    for (int i = 0; i < userList->GetCount(); i++) {
        IZoomVideoSDKUser* user = userList->GetItem(i);
        if (user->GetVideoPipe()->getVideoStatus().isOn) {
            user->GetVideoCanvas()->subscribeWithView(hwnd, aspect, resolution);
        }
    }
}
```

Both callbacks belong to the delegate, her class implementing `IZoomVideoSDKDelegate`.